A commercial lending manager reviews write-ups from six loan officers, and each one arrives laid out differently. He wants Claude to follow the bank's template every time it helps with one.

Skills are the tool for this. They are reusable, encoded workflows, made of instructions, templates and optionally scripts, that teach Claude to complete specific tasks in a repeatable way. They are best used for work that follows a standard format.

Anthropic's guide "Claude for the financial industry" calls skills especially valuable in heavily regulated industries like financial services and insurance, where consistency matters. One of its examples fits his problem: a credit memo skill captures the firm's template, required disclosures and formatting. The other example is a KYC skill, which captures the onboarding checks the compliance team runs on every new client.